Can a schema describe the JSON that the application expects from Claude? That question decides between two approaches on Claude Platform. If the output needs more room than a schema gives, prompting techniques are the way to get consistency, for instance defining the format precisely or providing examples. If the JSON fits a schema and has to follow it, the developer should choose structured outputs over those prompt-level methods.